A dairy cooperative has a separate Claude organization for each creamery and one umbrella organization above them. A developer uses the umbrella's key to split costs by a `product_line` label and receives a `400` error every time.

The umbrella is a parent organization, and its key reports across the child organizations. Tags are the exception, because each organization has its own. On the Claude usage and cost endpoints (beta, header `analytics-usage-cost-2026-08-24`), a parent organization's key gets a `400` error for any request that groups or filters by project tag. The same holds for chat and session tags, which use `claude_apps` in place of `claude_project`.

The script should loop over the creameries and send the request with each child organization's Analytics API key:

```
group_by[]=tags.claude_project[product_line]
```

It can then combine the results into one table.